# Case study: one MCP tunnel, two installs, both CA places taken

A platform team on Claude Enterprise runs one MCP tunnel from two installs: a Helm cluster, and a Docker Compose first host with two hosts added to it. Each install uses a separate certificate authority (CA), so **Certificates** on the tunnel's page lists two unrevoked CAs, which is the limit.

**Matching the case.** The team goes through the cases in order. No replacement is partway done, so the case of continuing with a recorded old fingerprint doesn't apply. The second case does: two clusters or first hosts each use one CA, which requires removing an install. Revoking an unused certificate is reserved for situations that match neither.

**Picking the install.** The Compose install's CA expires first, so that install goes. The two added hosts are removed before the install itself.

**Deciding when it returns.** The answer depends on the cluster's CA.

- If that CA needs no replacement, the team adds the Compose install again and stops.
- If it does need replacing, the Compose install stays out until the cluster's procedure has completed its last step. A new Compose CA added earlier would occupy the place that the procedure needs. Should setup stop at the limit during a replacement, the team makes room and continues at **Run setup** with the recorded old fingerprint; it doesn't begin again.

**Bringing it back.** A removed cluster is restored by adding the cluster, and hosts by adding each host, without reusing a revoked CA. Here the Compose hosts have lost their first host. The team first gets new tokens and sets up a Docker Compose host with the same tunnel and routes, leaving out **Create a tunnel and its tokens**, and then adds each host.